**Enterprise Frontier Safeguards: retention, storage and review**

Enterprise Frontier Safeguards brings Zero Data Retention (ZDR) to eligible organizations that use Claude's most capable models, and it is a Messages API feature. Encrypted copies of prompts and responses, termed Sealed Safety Data, go to storage that the organization owns. Anthropic Human Review is always off, so cases flagged by automated safety monitoring are reviewed by the organization's own team.